A flooring retailer's quote tool asks Claude Opus 5.6 how many boxes of tile a job needs and requests just the figure, which goes straight into an order field. It runs at `low` effort. Now and then the figure is wrong.

This matches a known behavior: asked for only a number at the `low` or `medium` effort level, Claude Opus 5.6 occasionally skips steps and miscalculates. An application that depends on bare numeric answers should add this to its system prompt:

```text
Before you give a number, work the calculation out step by step, in your thinking or with a tool, even when the user asks for the number only.
```

The text directs the working into the model's thinking or a tool, so the tool can keep asking for the figure alone. Anthropic's testing found significantly fewer errors with it, at the price of a very small rise in output tokens.